**Running an MCP client and MCP server on one machine**

Most often, the two ends of a Model Context Protocol (MCP) connection sit on the same machine: the MCP server that offers tools runs locally, alongside the MCP client that your application's server uses to reach those tools. Messages have to travel both ways between them. In this typical setup, the channel they communicate through is standard input/output, though MCP doesn't require that particular method.